**Shell commands work over SSH but Claude Science code doesn't**

When shell commands run on a member's SSH machine and Claude Science code won't, a Team or Enterprise Owner should check **Members' computers**, which that code needs and shell commands don't. If members can't use **Add compute** for chats, or can't reach an SSH machine from a phone or the web, look at **Computer access** under **Organization settings > Capabilities**. Any SSH use also depends on **Desktop** remaining on in the Claude Code settings. Limiting connections to chosen hosts is possible as well.